**`allowed_hosts` at runtime: an error for fetch, omission for search**

`allowed_hosts`, the host list of a cloud environment with `limited` networking in Claude Managed Agents (beta header `managed-agents-2026-04-01`), affects the two web tools differently while a session runs. Calling `web_fetch` on a URL whose host the list does not match produces an error result with the code `url_not_allowed`. By contrast, `web_search` leaves results from unmatched hosts out of what it returns.